**What slash name does a plugin's skill get in Claude Code?**

*My skill is called `file-expense`. I loaded the plugin and expected to see `/file-expense`. Am I looking for the wrong thing?*

Yes, look for a name that includes the plugin too. In a Claude Code session with a plugin loaded, the skill appears in the form `/<plugin-name>:<skill-name>`, with a colon between the two parts. If your plugin's manifest sets `name` to `expense-reports` and the skill lives at `skills/file-expense/SKILL.md`, you will see:

```text
/expense-reports:file-expense
```

To check it, start a session with the plugin loaded, for example with `claude --plugin-dir ./expense-reports` from the folder that contains the plugin, and look for the prefixed name.